Picking a report depends on what is being tracked. For code execution on Claude Platform, only the cost side has data, so the request goes to `/v1/organizations/cost_report`; the usage report omits it. For Priority Tier the situation is reversed: its billing model differs, its costs never appear in the cost report, and tracking happens through `/v1/organizations/usage_report/messages`. Together these endpoints form the Usage and Cost API, a legacy API supported for Claude Console organizations.